Protection of human subjects is cited through 21 CFR Part 50, and Institutional Review Boards through 21 CFR Part 56, in a protocol's regulatory references. A drug study cites 21 CFR Part 312, whereas a device study cites 21 CFR Part 812. Good Clinical Practice is covered by ICH E6(R2) of November 2016, and ethical principles for medical research by the 2013 WMA Declaration of Helsinki. Other relevant FDA/EMA guidance completes the group, which is category F of the References in Anthropic's clinical-trial-protocol skill from the anthropics/healthcare repository.